**Policy proposal format in the OpenShell policy advisor guide**

`policy_advisor.md` is NVIDIA OpenShell's policy advisor guide, kept as an unmodified copy from OpenShell v0.1.2 in the self-hosted sandboxes example of anthropics/claude-quickstarts. It shows a policy proposal as JSON with an `intent_summary` string and an `operations` array of `addRule` entries. Each `addRule` has a `ruleName` and a `rule`, and the `rule` holds `name`, `endpoints` and `binaries`, with every binary given by `path`.

```json
{
  "intent_summary": "Allow gh to update repository contents in NVIDIA/OpenShell only.",
  "operations": [
    {
      "addRule": {
        "ruleName": "github_api_repo_contents_write",
        "rule": {
          "name": "github_api_repo_contents_write",
          "endpoints": [
            {
              "host": "api.github.com",
              "port": 443,
              "protocol": "rest",
              "enforcement": "enforce",
              "rules": [
                {
                  "allow": {
                    "method": "PUT",
                    "path": "/repos/NVIDIA/OpenShell/contents/**"
                  }
                }
              ]
            }
          ],
          "binaries": [
            {
              "path": "/usr/bin/gh"
            }
          ]
        }
      }
    }
  ]
}
```